**Navigation controls in the Train the Trainer deck**

The Back and Next buttons, the arrow keys and the "Jump to section" menu are the three ways to move through the deck in Claude Academy's AI Fluency for pK-12 Train the Trainer kit. The deck is the full workshop in slides, and a facilitator presents it from the lesson named "Deck and facilitator guide" using any of these controls.